# How to steer Claude Code while a turn is running

These steps rely on changes made in Claude Code 2.1.234 (August 17, 2026). Run `claude --version` to check your installed version.

1. **Change a permission rule.** Type `/permissions` without waiting for Claude to finish. Version 2.1.234 allowed the command mid-work, with rule changes applying to the rest of the current turn.

2. **Add a directory.** Use `/add-dir <path>`, which the same release allowed while Claude is working.

3. **Open a dialog.** In the fullscreen TUI (terminal user interface), six dialogs began opening mid-turn: `/add-dir`, `/autocompact`, `/theme`, `/help`, `/config` and `/advisor`.

4. **Interrupt without losing selected text.** Press Esc. In fullscreen mode, Esc stopped clearing a mouse text selection. It interrupts or dismisses as usual, and the selected text stays highlighted.

5. **Pick the effort level from another device.** With Remote Control, which links a phone or claude.ai/code to a session hosted on your computer, choose an effort level on either client. The release made those picks apply to terminal-, Desktop- and VS Code-hosted sessions, and made each session publish its effort level to connected clients.

6. **Check the session's state from that device.** For Remote Control sessions started from Claude Code Desktop or VS Code, both phones and claude.ai/code began receiving permission mode changes. Updates about the model go to claude.ai/code.

Step 3 and step 4 describe fullscreen behavior specifically, and step 6 covers sessions started from Desktop or VS Code.